**Finding out whether a customization is breaking Claude Code**

When Claude Code misbehaves and you suspect something you configured, first see whether the problem survives with customizations off. If it vanishes, the suspects shrink to the disabled items, and you can then inspect each kind directly: what loaded into context with `/context`, MCP servers with `/mcp`, and hooks with `/hooks`. If it persists, the next test is a session with none of your own configuration. The command for that first test is:

```bash
claude --safe-mode
```